A program officer at a charitable foundation is weighing a new grant area in soil science. Before the board meets, she needs to know who publishes the most on it, where they work, who already pays for the research, and whether the field is getting bigger.

The research-landscape skill, part of the OpenAlex plugin for Claude, addresses those questions. Using OpenAlex, described in the plugin's listing as the free and open index of the world's scholarly research, the skill maps who works on a research topic. That map covers the leading authors, institutions, countries, journals and funders, along with how output has grown. It is meant for cases such as a user asking who publishes most on something, so once the plugin is added she can put that question about soil science to Claude directly.